**`TypeError` and `RangeError` in the Anthropic SDK for TypeScript**

`TypeError` is the error that the CLAUDE.md of anthropic-sdk-typescript prescribes for a failed check, wherever any JavaScript library would throw it. `RangeError` takes its place when a value is out of range. The rule also covers options that can't be combined. The document's example is `buildHeaders`, which does this for a header name that isn't a string. A bare `Error` is discouraged, since a caller can't tell it apart from anything else.